**Worked example: one alcohol clause, three rules**

The Claude Cookbook guide "Content policy enforcement with Claude" (a Python notebook) has Claude compile a synthetic ad policy into JSON rules. The policy is invented for teaching and does not represent real advertising requirements. It is written as numbered prose for human readers, and the compiler must convert each clause into one or more checkable rules over the extraction schema, the typed fields taken from an ad.

Clause 1.1 accepts alcohol advertising only when targeting is set to 21+ and the creative carries a responsible-drinking message. It also forbids depicting anyone who appears to be under 25. That makes three separate requirements, and one of the compiler prompt's six compilation rules says that several requirements become several rules. The sample compile published on August 13, 2026 produced these lettered ids:

- `1.1a_alcohol_targeting_21`
- `1.1b_alcohol_responsible_message`
- `1.1c_alcohol_no_under_25`

Another compilation rule splits scope from violation. Whom a rule covers belongs in `scope`, and the breach itself belongs in `when`.

No schema field records whether a person looks under 25, and the prompt forbids inventing fields. The permitted route is a derived field, a boolean declared under `derived_fields` with a `judge` instruction that is answered during extraction:

```json
"depicted_person_apparent_under_25": {
  "type": ["boolean", "null"],
  "judge": "True if any person depicted appears to be under 25. Null if no people or indeterminate.",
  "source_policy": "1.1"
}
```

The same compile created `depicted_person_apparent_under_25` and `responsible_drinking_message_present`, each with its own `judge` text. Other clauses that called for judgment led to derived fields such as `credit_terms_shown` and `guaranteed_winnings_or_risk_free_bet_claim`.